**`send_` on `client.beta.sessions.events` (Anthropic Ruby SDK)**

`send_` is the method for sending session events in the Anthropic Ruby SDK, and its last character is an underscore. It is reached from an `Anthropic::Client` instance through the `beta` namespace, then `sessions`, then `events`. In an application traced with OpenTelemetry, calling it from inside one of the application's own spans makes that span contain the SDK span, which in turn contains the Claude API span.

```ruby
client.beta.sessions.events.send_
```

The line above shows the method path only, without arguments.